Claude Cowork, the desktop app, is one of the places where Anthropic's Claude for Legal plugins can be installed. The QUICKSTART.md file in the anthropics/claude-for-legal GitHub repository gives three steps for it. The user first installs Claude Desktop from claude.com/download, then gets access to Claude Cowork, and finally follows the instructions in a video that QUICKSTART.md links to.